**Can I attach a changelog when publishing a plugin through the Claude Enterprise Plugins API? I'd also like to set the version number in the same form post.**

The changelog, yes. The version number, no. `POST /v1/organizations/plugins` has an optional `release_notes` field with room for up to 5,000 characters. That text is displayed in claude.ai's version history and comes back on the version object. The form has no field for the version number, because the API reads `manifest_version` from the files you upload. The same holds for `name`, `display_name` and `description`. To control any of those four, edit the plugin's manifest (`.claude-plugin/plugin.json`) before packaging, where they are declared as `name`, `displayName`, `description` and `version`.